R&D/Revenue (research and development relative to revenue) and Pipeline Value are the extra measures to include when the companies being compared are in Healthcare. When they are in Manufacturing, the additions are instead Asset Turnover and CapEx/Revenue (capital expenditure relative to revenue). These industry-based extensions to a comparable company analysis are specified by the `/comps` slash command, part of the financial-analysis plugin in Anthropic's GitHub repository anthropics/financial-services.